Whether an incoming JWT (JSON Web Token) qualifies for a Claude API federation rule depends on all of the rule's populated match fields passing. If both `subject_prefix` and `audience` are filled in, for example, the token has to satisfy both of them. Fields left out are skipped and play no part in the decision. The beta object that holds these matching fields is `BetaFederationRuleMatch`.